A sales operations lead has just finished a quarterly review with Claude and is looking at a table of companies that opened deals after her reps reached out. She wants the list to stay somewhere her team can work from it once the conversation ends.

Common Room's partner-built plugin, published in Anthropic's knowledge-work-plugins repository, covers this in its roi-attribution skill. The skill ties rep activity in Common Room to Salesforce outcomes such as opportunities, pipeline and closed won. Its last stage, Step 6, tells Claude to offer to save the result as a Common Room segment, a named group of organizations.

The offer is conditional. Claude makes it when the attribution produced a list worth acting on. If she is interested, Claude shows her the proposed segment name and count and asks before creating anything.